Checking Claude Managed Agents sub-features one at a time for HIPAA eligibility gives the same result every time, since none of them qualifies. The rule is written to cover every sub-feature at once. Among those covered is the beta capability that lets an agent keep project conventions and domain context from session to session, known as memory stores, which is not eligible for HIPAA.